**Reading part of a large page**

A long page may hold far more elements than a task needs, so the Claude API's browser use tool (`browser_toolset_20260801`) allows a narrower read. Supplying a container's reference, or the interactive filter, brings back a focused subtree. These are two possible inputs:

```json
{"ref": "ref_2"}
```

```json
{"filter": "interactive"}
```

Both belong to the `read_page` member, whose output labels each element with a reference, as in the line `link "Pricing" [ref_5]`.